# Review comments on a draft summary of Claude Desktop usage

An analyst drafted a monthly summary from the **Desktop usage** page, which the Enterprise Admin Console provides for Claude Desktop third-party (Desktop 3P) deployments. The reviewer marked five sentences.

> "The token total on the page is everything our provider bills."

That total omits cached tokens, which the provider also bills. Click **Export** for a CSV file that lists input, output and cached tokens and any estimated cost. The file covers each member who matches the table's search, so check the search before exporting.

> "These counts are exact."

Call them approximate. When an app stops unexpectedly, its last few minutes of counts can be lost.

> "All dates are in local time."

Days on the page are in UTC. The exception is the time of a Claude Code settings download, which follows the browser's time zone.

> "The usage labeled Claude Code is our terminal usage."

**Claude Code** is the page's label for the Code tab in Claude Desktop.

> "Reports send only a short model name."

Usage reports carry the model identifier exactly as the provider or configuration identifies the model. That may be as short as `claude-sonnet-5`. For Amazon Bedrock, it can instead be an inference profile ARN that includes the AWS region and account ID, and the account ID is masked before sending in Claude Desktop 1.52386.0 and later. For Google Cloud, it can be a resource path containing the project ID. State which provider and app versions the summary covers.